**`BetaGCPExternalKeyConfig` in Create External Key**

`BetaGCPExternalKeyConfig` is the Google Cloud form of `provider_config` in the Claude API's beta Create External Key endpoint, `POST /v1/organizations/external_keys`. It has two fields. `type` is set to `"gcp"`, and `key_name` is a string holding the full resource name of the Cloud KMS key. The placeholder below stands for that resource name.

```json
{
  "provider_config": {
    "type": "gcp",
    "key_name": "<full resource name of the Cloud KMS key>"
  }
}
```